Three dictation failures inside a 10-second span make Claude Code suspend voice dictation, and the suspension lifts once 10 seconds have gone by since the first failure. In versions earlier than v2.1.202, the count included start-up failures only. Such repeated failure generally points to a machine that can't capture audio, for example because microphone permission was denied, the shell is remote with no audio passthrough, or the server is headless. Verify a working input device and correct the cause before trying again. The message on screen is `Voice input is failing repeatedly and has been paused`.